**Two Business Associate Agreements, two separate rules**

Enterprise Frontier Safeguards (EFS) is a beta offering on Google Cloud's Agent Platform. It places encrypted copies of the prompts and responses it covers in Cloud Storage buckets within the customer's Google Cloud project. A Business Associate Agreement (BAA) affects EFS differently depending on who the other party is, and the two cases are easy to mix up.

*A BAA with the cloud provider.* This agreement leaves the rule on protected health information (PHI) untouched. EFS must not be used for traffic that includes PHI, whether or not such a BAA exists. The restriction is about the content of the traffic.

*A BAA with Anthropic.* Here the restriction is about the organization. If the company has a BAA with Anthropic, EFS is currently unavailable to that organization on Agent Platform. Filtering PHI out of the traffic does not change the answer, since availability turns on the agreement itself.

| Situation | Consequence for EFS on Agent Platform |
|---|---|
| Traffic includes PHI | Do not use EFS for it |
| BAA with the cloud provider | PHI is still prohibited |
| BAA with Anthropic | EFS is not currently available to the organization |

An organization that clears both rules still has other limits to check. EFS applies only to the endpoints and models that its setup guide lists, and it does not cover batch prediction. The guide, along with access itself, is provided by the Anthropic account team; the Anthropic sales team is the contact when no account team exists. Before anything else in that exchange, the organization should say whether data retention or data sharing is on for any Claude model in its projects.